# Three cases, one reviewer, one event: preservation under CMEK

With customer-managed encryption keys (CMEK), stored data is encrypted under a key that the customer manages. A limited exception, called preservation, lets Anthropic keep specific records under Anthropic-managed encryption instead. It is best learned as three questions: on what grounds, by whose decision, and with what trace.

**Grounds.** Only three narrow cases permit preservation.

| Case | Examples or scope |
|---|---|
| Anthropic is required by law to retain records | Material reported to NCMEC under 18 U.S.C. § 2258A |
| Exigent risk of serious harm | CBRNE weapons development, offensive cyberattacks, imminent threats of violence |
| Violation of contract terms | Section D.4 of Anthropic's Commercial Terms of Service, or equivalent terms in the customer's other applicable agreement with Anthropic |

**Decision.** A human reviewer must explicitly decide to preserve a record, and the preservation follows Anthropic's retention policy for commercial data. This requirement applies outside of screening for child sexual abuse material (CSAM).

**Trace.** No preservation goes unrecorded. For each instance, a corresponding event is generated in the Compliance API Activity Feed, and the event carries a reason code conveying why the preservation took place.

Preserved records should be kept distinct from a second category that also sits under Anthropic-managed encryption: safety screening metadata. Anthropic's automated safety scans produce derived records such as pattern identifiers and match indicators, which are not conversation content. That metadata is retained and stays readable after the customer's key has been revoked.